**Kubernetes control pod for the egress check script**

In Kubernetes, the control run of `egress-check.sh` takes place in a pod that the runner egress rule doesn't cover. The script verifies that rule for Claude Code's self-hosted Agent Proxy, which is in public beta. Prepare the control pod this way:

- Create it in another namespace, with default DNS settings and no egress policy.
- Leave the init container off.
- Set its `net.ipv4.ping_group_range` sysctl to `0 2147483647`.

Once the pod is running, start the script in it with `kubectl exec`.